`anomaly_rules.md` is a reference file of the payroll-prep skill in Anthropic's Small Business plugin, kept in the GitHub repository anthropics/knowledge-work-plugins at `small-business/skills/payroll-prep/reference/anomaly_rules.md`. It lists every payroll check the skill runs, the condition under which each one fires, and the words to use when reporting it. All of the checks end the same way: they raise a flag to the business owner. The file is explicit about the limit of that role: "None of them fix anything."